A network administrator at an engineering firm lets Cowork, part of Claude Desktop, reach Ubuntu's servers through the company firewall. After an update, users report that package updates in Cowork fail, and the firewall log shows blocked HTTPS connections to Ubuntu hosts.

The traffic changed in Claude Desktop v19.9903.0 (2026-12-10), which bundled Claude Code 2.1.341. With that release, Cowork began getting Ubuntu package updates over HTTPS. Where Cowork reaches Ubuntu's servers through a firewall, HTTPS must be allowed to these hosts:

```
archive.ubuntu.com
security.ubuntu.com
ports.ubuntu.com
```

The third host, `ports.ubuntu.com`, is needed on Arm computers. The administrator adds HTTPS rules for `archive.ubuntu.com` and `security.ubuntu.com`, and because part of the staff uses Arm machines, he allows `ports.ubuntu.com` for those too.